**Self-test: when does the `claude-api` skill come into play?**

Background: `claude-api` is an open-source Agent Skill that equips Claude with up-to-date API reference, SDK documentation and best practices for the Messages API and for Claude Managed Agents (beta). Predict the outcome in each case, then read the answer.

**1. A TypeScript file imports `@anthropic-ai/sdk`.**
The skill activates automatically. An import of an Anthropic SDK is a trigger, and the Python equivalent is `anthropic`.

**2. A developer asks Claude to clean a dataset and train a classifier.**
No activation. ML/data-science work and general programming tasks fall outside the skill.

**3. A script imports the OpenAI SDK.**
No activation, because code that imports other AI SDKs is excluded.

**4. A developer adds citations to an existing Claude integration.**
It activates. Adding, modifying or tuning a Claude feature in a file counts: prompt caching, adaptive thinking, compaction, tool use, batch, files, citations or memory. A model reference counts too.

**5. Someone says, "Help me debug this Managed Agents session."**
It activates, since requests to build, debug or optimize with the Claude API, an Anthropic SDK or Managed Agents are triggers.

**6. After activation in a Go project doing batches, does Claude load every document?**
No. Progressive disclosure limits loading to what fits the language, the surface and the task.

**7. A developer with an empty folder wants a guided setup for a new Managed Agent.**
Manual invocation suits this. Wherever the skill is installed, `/claude-api` can be typed alone or followed by a subcommand or prose. This subcommand starts an interview-driven walkthrough:

```text
/claude-api managed-agents-onboard
```